**When an automated tuning loop ends**

After three rounds in a row that bring nothing, the search halts and reruns its best configuration afresh to confirm it. Up to that point, each round has tested exactly one change over the whole evaluation set. A change survived only if the metric shifted and the usage data showed the cause that had been predicted, for example fewer output tokens from lower effort. This one-change-per-round loop is how the `hillclimb` command of the Claude API skill operates.